**Amazon ECR, AWS CodeArtifact, and object names in Claude Tag**

Before planning work for Claude that touches Amazon ECR or AWS CodeArtifact, or that depends on object names, account for the limits Claude Tag places on each. Choosing to save an access key ID and secret access key doesn't remove them. Both the ECR and CodeArtifact limits and the object name limits hold for a custom connector that uses the **AWS SigV4** credential type with a stored access key.